Claude Desktop is the recommended starting point for Claude Code. After downloading the app, a user signs in with a paid Claude plan and opens the "Code" tab. Claude Code is included in Claude Desktop, so no separate installation follows. Sign-in is also already handled: Claude Code runs on the account that was used to sign in to Claude Desktop, and no second login step is needed.